The search team at a used-car marketplace is getting its own area on Claude Platform on AWS. A platform engineer drafts a single Terraform file that creates the new workspace and starts working inside it in the same run.

That job takes two configurations with the Anthropic Terraform provider. In the first, whose provider block points at an existing workspace, the `anthropic_workspace` resource creates the new one. It lands in the provider block's `aws_region`, so she checks that value before applying.

```hcl
provider "anthropic" {
  platform       = "aws"
  aws_region     = "us-west-2"
  aws_account_id = "123456789012"
  workspace_id   = "wrkspc_01AbCdEf23GhIj" # existing workspace
}

resource "anthropic_workspace" "search" {
  name = "search"
}
```

After `terraform apply` finishes, she takes the new workspace's ID and writes it as `workspace_id` in the provider block of a second configuration. That second configuration is the one that uses the search team's workspace, and its `aws_region` is the same `us-west-2`.